Matching a tracing need to the right call is a quick way to remember the OpenTelemetry setup for the Anthropic TypeScript SDK. All three objects below come from `@opentelemetry/api`.

- To have the SDK send `traceparent` and `baggage` headers, give it a propagator with `propagation.setGlobalPropagator`.
- To have SDK spans appear as children of your own spans, install a context manager with `context.setGlobalContextManager`.
- To put the tracer provider in place, call `trace.setGlobalTracerProvider` before the first call that should be traced.

A `TracerProvider` from `@opentelemetry/sdk-trace` registers no propagator, so the propagator call is needed in addition to the provider call.